**Can I switch to a different model when I resume a turn that stopped early on a message thread? Go SDK.**

No. A resume on an Anthropic Go SDK message thread (beta) must keep most request fields the same as the call that stopped. That includes the model, the user profile, the workspace and which MCP servers the request uses. If the turn started on `anthropic.ModelClaudeSonnet5_6`, the resume has to use that model too.

Some params can be replaced on a resume, one at a time, by passing them to the resuming call or by giving them a different value in `thread.Params`. The model, user profile, workspace and MCP server selection are not among the things a resume may change.